**How do I reset a counter my Claude Code mod saved? It comes back after every restart.**

I followed a tutorial that saves a count with `$.store.set('count', count)`, and now the number survives every new session. Can I wipe it?

**Answer:** Yes. `$.store` is the key-value store a Claude Code mod uses for values that persist between sessions on your machine, so restarting Claude Code won't clear it. Have the mod delete the key it saved:

```javascript
await $.store.delete('count')
```

Pass the same key you used with `$.store.set`. If your JavaScript code also keeps the number in a module-level variable such as `count`, that variable is a separate copy, so set it back to `0` too.